Code that checks caps for several Claude Enterprise members must tell two special values apart. A cap of `null` is unlimited. A cap of `"0"` is different, since it restricts the member to included usage only. The cap is reported as `amount`, alongside the member's `period_to_date_spend`. Looking members up one by one is unnecessary, because the Spend Limits API accepts a batch of IDs:

```python
client = anthropic.Anthropic()

effective_limits = client.beta.organization.spend_limits.effective.list(
    user_ids=["user_01AbCdEfGh", "user_01JkLmNoPq"], limit=100
)
```

The Python SDK method that returns these rows is `client.beta.organization.spend_limits.effective.list`.